The Pro-to-Max upgrade in Claude takes four steps. An existing Pro subscriber logs in to their Claude account, selects "Upgrade to Max," chooses the preferred usage tier (5x or 20x), and confirms the upgrade. The steps listed for free and new users also include entering payment information, but the steps for Pro users do not.